**Q: Apart from employees, pay and leave, does the Justworks server in the Claude marketplace have anything about the company itself or the account?**

It does. The Justworks Official MCP Server connects a Justworks account to Claude, and company data comes first in its tagline, "Access your company, employee, payroll, and time data". Its company and account tools, meaning named operations that the server offers, include these five:

- `get_company`
- `get_company_business_info`
- `list_company_custom_fields`
- `list_subscriptions`
- `get_session`

The first three carry "company" in their names and refer to the company, its business information and its custom fields. The last two are named for subscriptions and the session.